`auditor` is the checking worker in the Model Builder managed-agent template of Anthropic's anthropics/financial-services repository. Once the `builder` worker has written the financial model to `./out/model.xlsx`, `auditor` re-checks ties and balances. As a leaf worker (one of the template's three subordinate workers), it has only the `Read` and `Grep` tools and no connectors.